Before acting on a summary of customer feedback, a landscaper wants to know whether it covered everything or only what was easy to reach. The review-reputation skill in Anthropic's small-business plugin includes an example report, for the sample business Okonkwo Mechanical, that states how complete its review data is. Yelp was read from the web, and the report labels it "Yelp (web, partial)" with 6 reviews and the note "page shows most recent only." It explains why: "Yelp is partial: the public page paginates and older reviews were not readable." Google reviews came from an export that the owner, Ray Okonkwo, downloaded, with 14 reviews in the window. About those, the report says, "The Google export is complete for the window."